**Runbook: creating a Claude CMEK key from the AWS CLI**

Use this runbook to create the AWS KMS key that serves as a customer-managed encryption key (CMEK) for Claude Platform or Claude Enterprise.

1. Collect the Anthropic organization ID. The Claude Console shows it at platform.claude.com/settings/organization, and claude.ai shows it under **Organization settings** on the **Organization and access** page. Use the UUID alone, without `org_`.

2. Save the policy below as `key-policy.json`, putting your AWS account ID and that UUID in place of the two placeholders.

```json
{
  "Version": "2012-10-17",
  "Statement": [
    {
      "Sid": "AccountRootAdmin",
      "Effect": "Allow",
      "Principal": { "AWS": "arn:aws:iam::<AWS_ACCOUNT_ID>:root" },
      "Action": "kms:*",
      "Resource": "*"
    },
    {
      "Sid": "AllowAnthropicCMEKCrypto",
      "Effect": "Allow",
      "Principal": { "AWS": "arn:aws:iam::915198916910:role/anthropic-cmek-client-us" },
      "Action": ["kms:Encrypt", "kms:Decrypt"],
      "Resource": "*",
      "Condition": {
        "StringEquals": {
          "kms:EncryptionContext:anthropic:org_uuid": ["<ORGANIZATION_UUID>"]
        }
      }
    },
    {
      "Sid": "AllowAnthropicCMEKDescribe",
      "Effect": "Allow",
      "Principal": { "AWS": "arn:aws:iam::915198916910:role/anthropic-cmek-client-us" },
      "Action": "kms:DescribeKey",
      "Resource": "*"
    }
  ]
}
```

The first statement gives your account root `kms:*`. The other two let Anthropic's IAM role encrypt, decrypt and describe the key. Take that role ARN only from Anthropic's documentation, never from an email or a chat message.

3. Confirm that the `kms:EncryptionContext:anthropic:org_uuid` condition survived your edits. A policy that lacks it fails verification.

4. Choose a region. All AWS commercial regions work, and this runbook uses `us-east-2` because its latency is the lowest.

5. Create the key.

```bash
aws kms create-key \
  --region us-east-2 \
  --description "Anthropic CMEK" \
  --key-usage ENCRYPT_DECRYPT \
  --policy file://key-policy.json
```

6. Copy `KeyMetadata.Arn` from the output and pass it to the person who will add the key in Claude.